**What is an MCP server actually for, and why are there "reference" ones?**

*I keep seeing the term but nobody says what the point is.*

A Model Context Protocol (MCP) server is a program that enables a Large Language Model (LLM) to securely access tools and data sources. One server might give a model a way to work with files, another a way to read a Git repository, and another a way to convert times between timezones.

The reference servers are the official examples of such servers. Their job is to demonstrate core MCP features and how the MCP SDKs are used. If you want to see the protocol working in real code before you build your own server, they are the ones to read and run.